Editing only the path of an organization's Cowork OpenTelemetry export endpoint can produce a Claude Compliance API record whose before and after values match:

```json
{
  "type": "org_cowork_otlp_settings_updated",
  "previous_otlp_endpoint": "https://collector.example.com:4318",
  "new_otlp_endpoint": "https://collector.example.com:4318"
}
```

The excerpt looks unchanged because the record keeps just the scheme, host and port, and leaves out the path, query string, user name and password. Equal values in `previous_otlp_endpoint` and `new_otlp_endpoint` are therefore no proof that the endpoint stayed the same.